**Helm finished without errors on my self-hosted Claude Managed Agents cluster. Is there a quick test of the `runc` class itself?**

Yes. Begin by running a session so that a sandbox starts, then ask Kubernetes for the RuntimeClass, the object that selects the runtime and the nodes for sandbox pods:

```bash
kubectl get runtimeclass runc
```

In a correct setup, the output shows `runc`, the standard container runtime, as the handler. That covers the class. The check has a second half: list the pods in the `cma` namespace with the label `anthropic.com/role=sandbox`, and confirm that the session's pod has `runc` as its runtime class and sits on one of your sandbox nodes.